**Q: I've built with LLMs for a while but my sense of their limits is mostly gut feeling. Is there something more structured on Claude Academy?**

Look at "AI capabilities and limitations", which Claude Academy lists among the starting points of its AI Fluency collection. Its goal is to give you an accurate mental model of what large language models can do and what they cannot. Five topics are covered: next-token prediction, knowledge, working memory, steerability, and context limits. For someone who already uses these models, it supplies an organized picture of their abilities and limits to set against the intuitions picked up from practice.